**Q: I only use AI for work stuff like emails and slide decks. An overly agreeable assistant seems harmless there, right?**

No, it costs you something in exactly those tasks. Writing a presentation, brainstorming ideas and improving a draft all depend on honest feedback from the AI tool you use. Sycophancy, where an AI model tells you what you want to hear instead of what is helpful, takes that feedback away. Suppose you ask, "How can I improve this email?" A sycophantic model might answer "It's already perfect" when it could have suggested clearer wording or a better structure. Anthropic, which builds Claude, points to this kind of frustrating exchange as one reason sycophancy matters.